Knowing which change produced which effect matters in most rounds of tuning a Claude-powered app against an eval, but not in every one. If the uncovered dimensions are independent, and each is too small to produce a measurable score change alone, testing them separately would show nothing, and the real goal is simply to get them covered. Those circumstances justify bundling minimal coverage for all of them into one round. That round is the breadth pass, which knowingly sets aside the hill-climbing loop's one-change-per-round rule.